Deployment runs give a Claude Managed Agents (beta) scheduled deployment a history of its trigger attempts, one record per attempt, kept independent of the session lifecycle. A successful run holds the `session_id` of the session it started. A failed run, caused for instance by an archived environment or by rate-limited session creation, has `session_id: null` and an `error` instead.

```json
{
  "session_id": null,
  "error": {
    "type": "environment_archived_error",
    "message": "environment `env_01abc` is archived"
  }
}
```